The maintainer of an online shop's codebase has three chores waiting: a library update that might break things, a list of flaws with no sense of priority, and a custom check she can describe but has not coded. Semgrep has a feature for each, per Anthropic's case study, powered by a variety of large language models including Claude. Breaking change analysis examines dependency upgrades for breaking changes and automatically creates upgrade PRs (pull requests) that tell developers whether the version bump is safe or whether they need to refactor. File sensitivity classification assesses the criticality of files, elevating issues in high-risk components like auth or payments over low-risk ones. Rule-writing produces deterministic Semgrep rules from instructions given in natural language.